"Guides to common use cases" is the title of a collection in Anthropic's Claude Platform documentation. It holds five in-depth production guides, each explaining how to build one common application with Claude. The topics are ticket routing, customer support agents, content moderation, legal summarization, and commerce agents. Two of the five deal with customer support from different angles: one handles incoming tickets, and the other builds a chatbot.